**Q: Daily-brief quickstart, example preferences file: what headings does it have?**

Nine. In `managed-agents/daily-brief/preferences.example.md` in the anthropics/claude-quickstarts repository, they appear in this order:

1. Reader
2. Destination
3. Sources
4. Length
5. Mentions
6. Retired topics
7. Exclusions
8. Temporary rules
9. Stop condition

The file configures a scheduled Claude Managed Agents agent that posts a weekday brief to Slack. Reader says who the brief is for, Destination names the channel it is posted to, and Sources lists the Slack channels and GitHub repositories to read. Two headings start out empty in the template: Retired topics says "None yet." and Temporary rules says "None." followed by a note on the format.